**A second session fails while the first still holds the store**

If one self-hosted Claude Managed Agents session is running with a memory store and another session attaching that same store lands on the same host, the second work item gets refused. Both want one directory, because the path under `/mnt/memory/` is derived from the store name and can't be changed. The SDK's `EnvironmentWorker` (Python, TypeScript, Go) declines to mount over an existing path. Separate sandboxes solve the conflict: the container-per-session orchestration pattern, where a poller launches a new container for every session, avoids the collision with no extra work.